**`claude rm` and `claude respawn` for a session with nothing to resume**

`claude rm <id>` and `claude respawn <id>` are the two options for a stopped Claude Code background session whose saved conversation was removed by transcript cleanup. Claude Code won't open such a row in agent view (research preview) and says there is nothing to resume. The first command deletes the row, unless Claude Code refuses the deletion. The second runs the session's original prompt again.

```bash
claude rm <id>
claude respawn <id>
```